**Q: Our team is comparing AI models for an automation product, and I'm curious what the people at Tines liked about Claude's abilities. Did they point to anything in particular?**

They did. Stephen O'Brien, who leads the Product team at Tines, a workflow automation platform for security and IT teams, said in Anthropic's case study: "We love the Claude family of models—they've consistently topped the leaderboards, with particularly impressive capabilities in code authoring and tool use." The two capabilities he singled out were writing code and using tools. That is O'Brien's assessment of the Claude family as a whole rather than of one model version. Performance was not the final factor, though: the case study says Claude's availability in Amazon Bedrock decided the choice.